**Where should monitoring look for dropped memory changes?**

*SRE here. I'd like an alert when an agent's memory update gets thrown away in our self-hosted Claude Managed Agents setup. Tool errors seem like the obvious signal.*

Tool errors won't show it, so watch the worker's log. The worker is the process on your host that syncs memory stores with the sandbox. When a memory in an `access: "read_write"` store changed in the store and was also edited or deleted in the sandbox since the previous sync, the store's version prevails and the agent's edit or deletion is lost.

The tool call that made the change had already succeeded, and nothing informs the agent afterwards. The one sign of the loss is a warning that the worker logs. The feature is in beta.